Rosa Delgado runs IT for a regional logistics firm that uses Claude Enterprise. A colleague at another company told her that Claude could now choose a model on its own for each chat, and she wanted to know whether that applied to her organization too.

The feature her colleague meant is Auto, a model router that Anthropic announced in beta on December 14, 2026. A model router is a component that decides which model handles a request. Admins at eligible Claude Enterprise organizations can turn it on.

Being on Claude Enterprise is not enough to guarantee access, because not every organization is eligible. Rosa therefore has to find out whether her firm qualifies before she plans a rollout, and Anthropic's announcement points to the Help Center for more information.